**An ECS task is told the STS call doesn't exist**

Picture an ECS task requesting an identity token for Claude API Workload Identity Federation, only for its STS client to report no such operation. There are two things to check. First, tie the client to a region, in Python with `boto3.client("sts", region_name="us-east-1")`. Second, make sure the installed AWS SDK version contains the API. The region step is needed since regional STS endpoints alone serve `GetWebIdentityToken`.